**Looking honestly at a cease-and-desist recipient's own position**

After receiving a cease-and-desist letter, the recipient needs to know what the record says about its own infringement and how the price of complying compares with the price of fighting. It also matters whether the sender is a troll or a genuine claimant, which public dockets can help show when there is time to check them. Brand equity, customer relationships and the precedent set for similar incoming letters count as well. Anthropic's ip-legal cease-desist skill assigns this exposure assessment to Claude as step 3 of receive mode.